**Worked example: a new file from upload to review with the Frontify plugin**

Suppose a designer has finished a banner image and wants it stored, labeled and reviewed in Frontify, a place where brand content is kept. The Frontify plugin for Claude supports each step, since it lets users upload files, sort them into folders or collections, apply metadata and route assets straight through review workflows. The steps below pair each task with tool names from the plugin's Claude marketplace listing.

**Step 1: bring the banner in.** The listed tools for creating assets include `frontify_create_asset` and `frontify_create_asset_from_url`. If the designer later produces a corrected banner, the revision tools are `frontify_add_asset_revision` and `frontify_add_asset_revision_from_url`.

**Step 2: give it a place.** For organizing content, the listing names `frontify_create_folder`, `frontify_create_collection`, `frontify_add_collection_assets` and `frontify_create_project`.

**Step 3: describe it.** Tags, targets and metadata are covered by `frontify_add_asset_tags`, `frontify_add_asset_targets` and `frontify_add_custom_metadata`. A separate tool, `frontify_create_custom_metadata_property`, is named for creating a custom metadata property.

**Step 4: send it for review.** The workflow tools include `frontify_create_workflow_task` and `frontify_add_workflow_checklist_item`, along with `frontify_delete_workflow_task` for removing a task.

**Step 5: handle feedback.** Comments have one tool for writing and one for reading: `frontify_create_asset_comment` and `frontify_get_asset_comments`.

If a comment asks for a change to the banner, the designer returns to the revision tools from step 1 with the updated file.